# Cloud sandbox or laptop: where the work happens in "Ship Your First Managed Agent"

The fictional incident in Anthropic's "Ship Your First Managed Agent" workshop fires three pages, but behind them are only two root causes. A decoy, a run of errors that fix themselves, is mixed in. The mock evidence is split between two places, and the split shows the two ways an agent on Claude Managed Agents reaches data.

| | Cloud sandbox | User's machine |
|---|---|---|
| Evidence | `app.log`, 74,000 lines of JSON logs | `metrics.json`, `deploys.json`, `diffs/` |
| How agents reach it | They grep it in their sandbox | They call custom tools, whose handlers return it |
| Who runs the code | The agent, in its container | Handlers on the laptop, not in the cloud |

Custom tools are how the workshop connects the two sides: the agent in the cloud calls functions on the user's laptop over the event stream.

Skills are a third ingredient. The workshop describes a skill as a folder of instructions that the agent loads on demand and that is published as versions. The `postmortem-report` skill illustrates how little such a folder needs to hold, since it only says what a postmortem must contain. Producing the PDF is sandbox work: the agent writes and runs its own code there and computes the charts from the log. A file saved under `/mnt/session/outputs/` then crosses back to the user through the Files API.